**Why did an upload arrive as `application/octet-stream` with a null size?**

*I thought Anthropic measured and identified every file before calling my Inference hooks server.*

It doesn't guarantee either. In a file frame (the upload request sent to Claude Enterprise organizations with **Check files** on; file checks are in beta), `media_type` is best effort. Anthropic reads it from the bytes where possible, otherwise uses the caller's claimed type, and sends `application/octet-stream` when neither yields one. `size_bytes` may be a number the caller reported, and it's `null` if Anthropic doesn't know the size when sending the frame.

`file_name` is similar: it's the caller's name or a replacement set by the upload route. Long names can be cut, usually keeping the extension, so the characters just before the extension are unreliable.